A pooler in transaction mode can't sit between the migration and the database when self-hosted Claude Managed Agents is upgraded from 0.17.0 or earlier. If it does, the migration or the server fails. The remedy is a connection string for the migration that reaches the database directly. Where it goes depends on how you deploy: Kubernetes takes it in the server values file as `migrate.database.url`, and Docker Compose takes it as `store.migrate_database_url`.